Who supplied the number decides whether an unconfirmed rate may price a job. If the plant itself gave a best guess during onboarding, stated the assumption behind it and saw it recorded, the figure can be used. If it is a "typical" shop rate produced by the model or a value looked up somewhere, it belongs to nobody and is refused. In Claude for Manufacturing the first kind is a placeholder and the second an invented rate, and only placeholders are priced on.